Centralized Management changes who enables the Compliance API for a Claude Enterprise organization, and where. If the parent organization is enrolled in it, a parent organization owner enables the API on the API keys page of admin.claude.com. Otherwise the primary owner does so on the API settings page in claude.ai (**API** under **Organization settings**). Enablement occurs at the level of the parent organization and cascades to all linked organizations (the workload organizations under the parent), whether they are claude.ai or Claude Console organizations.